**`updated_at[lte]` and `updated_at[lt]`: the ending time**

`updated_at[lte]` and `updated_at[lt]` give `GET /v1/organizations/academy/enrollments`, the Admin API call for Claude Academy enrollments, a time to read to. They share the two requirements of every `updated_at` filter. The sort field must be changed from its default, `created_at`, to `updated_at`, and the time must state a time zone.

```
GET /v1/organizations/academy/enrollments?order_by=updated_at&updated_at[lt]=2026-10-08T18:04:10Z
```